Checking how much time off remains, requesting time away, reading past pay with full earnings and deduction detail, and seeing withholding put in plain language are all tasks that an employee can do inside Claude. They come from the isolved People Cloud connector, which brings an employee's own isolved HR data into Claude. Which of these tasks work for a particular person varies with how the organization has configured isolved and which services it has enabled.